**Where do advisor output and compaction results go on the Claude API?**

*Both of these produce extra content on the server. Who ends up holding it?*

It comes back in the API response. With the advisor tool (`/v1/messages` with `advisor`), the advisor model's output is returned in the response, and nothing is stored server-side afterward. With threshold compaction (`/v1/messages` with `context_management`), the server-side compaction results are returned and round-tripped statelessly through the API response.

In the Messages API, both features are eligible for zero data retention (ZDR), Legacy and Enterprise Frontier Safeguards (beta) alike. Neither is HIPAA eligible. ZDR eligibility and HIPAA coverage are separate questions, so a request that succeeds under ZDR doesn't show that your business associate agreement (BAA) covers the feature.